How does a C# program know it is time to read the results of a Claude message batch? It holds off on calling `client.Messages.Batches.ResultsStreaming` until the batch reports that processing has finished. In the Anthropic C# SDK, the signal is the string `"ended"`, tested with a direct comparison against the batch object's `ProcessingStatus` property.

```csharp
batch = await client.Messages.Batches.Retrieve(batch.ID);

if (batch.ProcessingStatus == "ended")
{
    await foreach (var item in client.Messages.Batches.ResultsStreaming(batch.ID))
    {
        Console.WriteLine(item.CustomID);
    }
}
```